**Q: ThunderPhone via Claude: am I forced to get a new number from them?**

No. The ThunderPhone connector for Claude offers two routes to a phone number for your AI phone agents. One is to search for numbers and provision them directly from Claude. The other is to bring your own SIP/VoIP numbers, so a team that already has numbers of that kind can use them with ThunderPhone, the voice AI platform behind the connector. If you later want to remove a number, the connector includes a `delete_phone_number` tool, and ThunderPhone's listing says that deleting a phone number needs a second confirmation step before anything changes.